A sales manager pays for costly prospecting tools, yet his reps still lose hours hunting through the news for companies to call. Chronograph's sales teams faced a similar drain, spending dozens of hours weekly on lead generation. According to Anthropic's case study, they built custom workflows with Claude that monitor media sources and industry announcements for leads. The workflows save dozens of hours weekly and replace expensive vendor tools. Michael Santos, Global Head of Sales at the portfolio monitoring company, pointed to the Model Context Protocol (MCP), which connects business systems to Claude: "Integrating Claude and especially its MCP integrations into our workflows helps our sales reps save significant time on administrative tasks before and after meetings—giving us more time for building relationships and driving outcomes for our revenue pipeline."